**The ask decision for a custom tool**

Ask is a decision that the server can return after evaluating `tools.custom.permission_policy` on `anthropic_beta_bedrock_agent`, the Anthropic Terraform provider's resource for a Managed Agents agent on Amazon Bedrock. On ask, the client first answers with `user.tool_confirmation`, naming the event id of the call's `agent.custom_tool_use` event. If it allowed the call, the client then runs the tool and sends `user.custom_tool_result` for the same id.